**We linked several cloud projects to Anthropic so we can send user profile IDs. Anything to do once they all verify?**

Yes: tell your Anthropic account team which accounts or projects you linked. When the reason for linking cloud accounts in Anthropic's Verification Portal is to send user profile IDs, that message is the step that remains after the link.

List every account or project you linked for this purpose. Check, too, that you linked them from the organization that creates your user profiles, which is the one to use for this purpose. You can't move a linked account to another organization yourself, so a mistake there goes to your account team or Anthropic support.